**Troubleshooting: 400 errors from features combined with on-demand compaction**

On-demand compaction is the Claude Messages API beta (header `compact-2026-09-04`) in which a request with the `compaction` parameter returns a signed `compaction` summary block. Some 400 errors come from other features present in the same request.

**Symptom: the compaction request fails in an agent that uses async tools.**
With async tools, a `tool_result` block can have `status: "running"`. Any request that sets `compaction` is rejected with a 400 if `messages` includes one. Waiting for the tool to finish does not clear the error. What counts is whether the running block is still in `messages`, and the rejection lasts for as long as it stays there.

**Symptom: counting tokens for that history fails too.**
Normally the token counting endpoint pays no attention to `compaction`. The running `tool_result` block is the exception: a counting request that sets `compaction` and includes such a block receives the same 400 error.

**Symptom: failures occur both at compaction and on the turns after it.**
Look for `output_config.task_budget.remaining`, the remaining value of a task budget. It can't be sent alongside `compaction`, nor on any request that carries the block. Leave it unset in both places.

**Related check: is the conversation a message thread?**
Message threads don't offer on-demand compaction. For a thread on the Claude API, Claude Platform on AWS, or Claude in Microsoft Foundry, one form of threshold compaction (summarization at a token threshold) is accepted.